The team behind a sales reporting dashboard needs to fetch a file from the Claude API in their C# backend. The file is not JSON, and they wonder what object comes back when there is nothing sensible to parse into properties.

For this case the Anthropic C# SDK defines methods that return binary responses. They are used for API responses that shouldn't necessarily be parsed, such as non-JSON data, and their return type is `HttpResponse`. File download is one example. The parameters class `FileDownloadParams` lives in the `Anthropic.Models.Files` namespace and identifies the file through `FileID`:

```csharp
using System;
using Anthropic;
using Anthropic.Models.Files;

AnthropicClient client = new();

FileDownloadParams parameters = new() { FileID = "file_id" };

var response = await client.Files.Download(parameters);

Console.WriteLine(response);
```

Here `response` is an `HttpResponse`, which leaves the dashboard code to decide what to do with the file's content.